On the train home, a freelance programmer thinks of a quick experiment that she wants Claude to begin on her desktop computer. It belongs to no project yet, so she has no directory to point at from her phone.

Claude Desktop v18.35363.2 (2026-12-04) added a Code setting for this case, called "Sessions with no folder". It lets a phone or claude.ai start a Remote Control session, a session started from elsewhere that runs on your computer, without choosing a folder. The setting is off by default, so she has to turn it on in Claude Desktop before she can start sessions that way.

Not everyone can use it. "Sessions with no folder" isn't available in third-party deployments of Claude Desktop, or where a HIPAA restriction applies.